The matter-workspace skill in the employment-legal plugin of Anthropic's claude-for-legal repository gives Claude a fixed order of work. Claude first reads the practice-level configuration file and confirms that its `## Matter workspaces` section is populated:

```
~/.claude/plugins/config/claude-for-legal/employment-legal/CLAUDE.md
```

Next it dispatches on the first token of `$ARGUMENTS`, which is the subcommand (`new`, `list`, `switch`, `close` or `none`). The skill also tells Claude to show the user what changed and to confirm before writing.